**When an execution policy blocks a status line script**

On Windows, an execution policy can stop a `.ps1` script from running as the status line program for Claude Desktop on third-party (3P), the program that prints organization text above the message box. The user sees no error, only a missing line, because every non-zero exit code hides it. An administrator can check by searching `main.log` for `sessionStatusLine`: a script blocked this way produces an `ended with exit code` entry with code 1.